# Troubleshooting: List Workspace Members returns only 20 members

**Symptom.** A call to the Claude API's List Workspace Members endpoint, `GET /v1/organizations/workspaces/{workspace_id}/members`, succeeds, yet `data` contains 20 entries although the Workspace has more members than that.

**Cause.** The endpoint is paginated. Its optional `limit` query parameter decides how many items one page holds, and the default is `20`. A request without `limit` therefore receives at most that many members.

**Confirm it.** Look beyond `data`. The response has four top-level fields: `data`, an array of WorkspaceMember objects; `first_id` and `last_id`, each a string or null; and `has_more`, a boolean. If `has_more` is `true`, further results exist in the direction you asked for, and the 20 entries are only one page.

**Fix 1: raise the page size.** `limit` accepts values from `1` through `1000`.

```bash
curl "https://api.anthropic.com/v1/organizations/workspaces/$WORKSPACE_ID/members?limit=1000" \
    -H 'anthropic-version: 2026-10-21' \
    -H "Authorization: Bearer $ANTHROPIC_API_KEY"
```

**Fix 2: follow the cursor.** Because `1000` is the maximum, a larger page size cannot cover a Workspace with more members than that. Take `last_id` from the response, pass it as the `after_id` query parameter to get the next page, and continue until `has_more` is `false`.

**Related mistake.** Code that treats the response body as a bare array of members will not find them, since the body is an object. The members have to be read from its `data` field.